One early decision can't be revised when you build a bucket for Claude's Sealed Safety Data in your AWS account: where it lives. After creation, the bucket stays in that region, and its KMS key shares both the region and the account. The allowed list has three US options (`us-east-1`, which Anthropic recommends, plus `us-east-2` and `us-west-2`), two in the EU (`eu-central-1` and `eu-west-1`), and two `ap-` options (`ap-northeast-1` and `ap-southeast-2`). This placement rule belongs to the setup file for customer-owned storage on Amazon S3, part of the Enterprise Frontier Safeguards beta.